**We run Claude Platform on AWS in more than one region. Is there any way to see usage and cost split by region, or does it all get pooled?**

You can get that split by looking at workspaces. On Claude Platform on AWS, inference and resource requests target a workspace, and six things roll up at the workspace level: usage, quotas, cost, files, batches, and Skills.

Each workspace is also bound to exactly one AWS region. As a result, a per-workspace figure in the Claude Console (at `platform.claude.com`) belongs to a single region, which gives you per-region breakdowns. For example, the usage and cost listed for a workspace created in `us-west-2` are tied to `us-west-2`, since that workspace can only be accessed through the `us-west-2` endpoint.